**Missing files, schedules, instructions, or memory on an imported threaded project**

On a Team or Enterprise plan, the export omits both the instructions and the memory of a certain kind of claude.ai project. When an export does hold that memory, it reaches Claude Desktop in third-party (3P) mode only with **Bring Claude’s memory too** checked, and notes that can't be tied to a single project are skipped. Files and scheduled tasks aren't carried over either. These limits apply to projects with a main chat and threads, which version 20.24353.0 or later imports.